Imagine an engineer who spots an obsolete tunnel in the Claude Console and wants it archived. She holds the developer role, which lets her read the **MCP tunnels** page and each tunnel's details without altering anything. MCP tunnels are a research preview feature of Claude Platform that route traffic to private-network MCP servers. She needs to ask whoever creates tunnels, rotates the token, and manages certificates, since all of those tasks and archiving require the organization's admin role.